The head of technology at a buyout firm has been asked by the partners which AI tools would fit their existing habits. Everyone lives in spreadsheets, slides, documents and email, and he would like to watch the tools doing real investing tasks before he recommends anything.

He can see this in "Claude for Investing Teams", an on-demand webinar from Anthropic for investment professionals at private-markets firms. The presenters walk live through four workflows: deal screening, diligence, portfolio monitoring and reporting. They use two products for the walkthrough. One is Claude Cowork, and the other is the Office Agents for Excel, PowerPoint, Word and Outlook.

Those four applications match the spreadsheets, slides, documents and email that his partners use, so the demonstrations bear directly on his recommendation. He can watch the session at claude.com/resources/webinars/claude-for-investing-teams and note which workflows apply to his firm.